`ICustomizedUIMgrEvent`, `ICustomizedVideoContainerEvent` and `ICustomizedShareRenderEvent` are the three event listener interfaces named in the Zoom plugin's Windows Custom UI example for the Zoom Meeting SDK (anthropics/knowledge-work-plugins). According to the example, each has required virtual methods that an app must implement: 3 for `ICustomizedUIMgrEvent`, 6 for `ICustomizedVideoContainerEvent`, and 3 for `ICustomizedShareRenderEvent`. For the full list of those methods, the example points readers to a separate Interface Methods Reference.